The customer-research skill in Anthropic's customer-support plugin lists four customer-facing considerations for research that answers a customer question. Claude is told to flag an answer involving product roadmap, pricing, legal or security topics, which may need review. It should note when the answer differs from what may have been communicated previously, and suggest appropriate caveats for the response. Finally, it offers to write the reply: "Want me to draft a response to the customer based on these findings?"